**Q: I quit Claude Code halfway through planning a refactor, still in plan mode. If I resume from my terminal tomorrow, will it still be planning? And what if I fork it to try a second idea?**

A terminal resume without `-p` (`claude --continue`, `claude --resume <session-id>`, or `claude --resume <name>` matching one session) puts a session that ended in plan mode back into plan mode.

Forking changes that. With `--fork-session`, which resumes a copy of the conversation, Claude Code uses the permission mode a new session would start in. The same fallback applies in two other situations: when a deny rule removes the `ExitPlanMode` tool, and when the `permissions.denyInsteadOfPrompting` setting is on. Passing `--permission-mode` or `--dangerously-skip-permissions` also overrides the restored mode.